A presenter with a meeting coming up may want a deck's storyline tightened, while someone else may have rough notes that need to become slides in an existing deck. Other users face a stale presentation that needs updating, or slides a colleague shared that need reviewing. The Claude marketplace listing for the Google Slides plugin names each of these four situations as a case where connecting Google Slides to Claude is useful.